The owner of a furniture shop has a folder of product photos, a logo and a paragraph describing the spring campaign she wants. Her question is whether she must start from nothing or whether that material can become a finished piece.

OpenArt is an AI video agent platform, and its Claude Marketplace listing addresses this starting point. According to the listing, OpenArt's agents are powered by Claude and "turn a brief and the assets you already have into finished video, images and audio." Her paragraph would serve as the brief, and the photos and logo are the assets. The output is not limited to video, because images and audio are named as well. The listing adds that leading creative models are available in one place.